**The `$server` variable for self-hosted Claude Managed Agents on Kubernetes**

`$server` is a shell variable that holds the name of the server's Deployment in self-hosted Claude Managed Agents on Kubernetes. It is filled by querying the `cma-server` namespace for the Deployment labeled `anthropic.com/role=server`:

```bash
server=$(kubectl -n cma-server get deployment -l anthropic.com/role=server -o jsonpath='{.items[*].metadata.name}')
echo "$server"
```

When `echo` prints nothing, check that `kubectl` points to the right cluster.